Nadia's team runs code reviews with an agent built on the TypeScript Agent SDK. She wrote regular expressions to pull file names and problems out of the review's paragraphs, and they break whenever the wording changes.

The Claude Code `ReportFindings` tool removes the need for scraping. It reports code-review findings as a structured list, the `findings` array, so that Claude Code can render them instead of printing them as text. It requires Claude Code v2.1.196 or later.

Three rules shape the list. The most severe finding comes first, so Nadia can read from the top. A single call holds at most 32 findings. When no finding survived, the array is empty:

```json
{ "findings": [] }
```

Her code should treat that empty array as a valid result meaning there is nothing to report, and not as a malfunction.